**Did the MCP enum schema rework raise security concerns?**

When the Model Context Protocol (MCP) gained multi-select enum schemas and JSON Schema-compliant patterns for titled choices in elicitation, no security implications were identified. The work was only a matter of how schemas are structured and whether they comply with standards. That finding belongs to SEP-1330 (Elicitation Enum Schema Improvements and Standards Compliance), the proposal created 2025-08-11 that is now Final. Protocol changes made after its finalization are not reflected in it.